**Origin labels on third-party text in tool results**

An origin label is a statement, added by application code, that tells Claude where third-party text came from. On the Claude API it goes in the same tool result that passes the text on. A tool that returns an email, for example, can say that the text is the body of an email from an outside sender. The label lowers the risk from prompt injection but doesn't remove it.